A bootstrap server that issues a new credential on each request, or otherwise never repeats a response, keeps its changes from reaching Claude Desktop apps that are already running. Those apps display no restart prompt and pick up none of the new values until their next relaunch, because no two consecutive background re-checks agree. A difference limited to `expiresAt` does not cause this. To confirm the diagnosis, look in the desktop log `main.log` for `served configuration changed again before it was confirmed`.